**How large a request body must an Inference hooks server accept?**

Requests that Anthropic sends to a Claude Enterprise organization's AI security server arrive uncompressed, and 64 MiB is the ceiling for every kind of frame. A server that takes bodies up to 64 MiB is ready to receive uploaded files inside file frames (file checks are in beta). If it takes less, file frames have to be kept within its capacity, which an Owner does by reducing **Largest file size (MB)**. One of those two conditions has to hold before an Owner enables the setting named **Send file content**.